A Claude Code status line can show how many tokens your next request would have to cache again should the cached prefix go cold first. Claude Code v2.1.251 or later reports that count as `prompt_cache.recache_tokens_if_cold`. A compaction or a clearing of old tool results turns it to `null` until another request records how large the rewritten conversation is, so read it with a fallback:

```bash
jq -r '.prompt_cache.recache_tokens_if_cold // empty'
```